**Building an MCP server that returns visuals for Claude. What properties of the files should I watch?**

Format, animation, size and count all matter. When a client uses the MCP connector (beta) on the Claude Messages API with `mcp-client-2026-11-21`, the API can leave out images from a Model Context Protocol (MCP) tool because of the images themselves:

- The format is something other than JPEG, PNG, GIF, or WebP.
- The image is animated. GIF is on the format list, but an animated one can still be dropped.
- The image is very small.
- The images are too large, or there are too many of them.

These are cases where omission can happen, and the list isn't exhaustive. A dropped image is replaced by a `text` block and the response continues.